**A 400 from our fallback credit handler reached the app layer even though a no-token resend was never tried. Bug?**

If the refused response contained `server_tool_use` or `mcp_tool_use` blocks, that is the intended behavior. Fallback credit (Claude API beta, header `fallback-credit-2026-07-01`) discounts a retry on another model that sends the refusal's token. A retry without the token would run the server tools again, so the Python pattern queues it only when neither block type appears:

```python
types = {block.type for block in response.content}
if types.isdisjoint({"server_tool_use", "mcp_tool_use"}):
    attempts.append((messages, None))
```

When tools did run, the last entry in the `attempts` list is the one that carries the token, and its 400 error propagates to your code. Your application can then display the cost or ask for confirmation before running the tools again.